**Q: My team wants a firm cap on what one Managed Agents session can spend. My understanding is that the budget limit really halts model calls instead of only warning us. Is that how it works?**

Yes. In the beta Managed Agents Sessions API on the Claude platform, `BetaManagedAgentsBudgetLimit` is a hard spend ceiling. The session tracks its list cost, and once that tracked cost reaches the value of `max_list_cost`, the session stops issuing new model requests. The trigger is the tracked list cost reaching the ceiling, and what stops at that point is new requests to the model.

Check the units when you set it: a Managed Agents budget's amount is expressed in cents, so "500" means $5.